`BetaToolResultBlockParam.Builder.contentAsJson(Object)` is the Anthropic Java SDK method, among the beta message types, that passes a tool's result object back to Claude. The same builder takes `toolUseId(...)`, set to the ID of the tool call being answered. `BetaContentBlockParam.ofToolResult(...)` wraps the built result as a content block. Below, `toolUseBlock` is Claude's `BetaToolUseBlock` and `result` is the object that the tool returned.

```java
BetaContentBlockParam block = BetaContentBlockParam.ofToolResult(
    BetaToolResultBlockParam.builder()
        .toolUseId(toolUseBlock.id())
        .contentAsJson(result)
        .build());
```